**Q: I'm using Claude on Google Cloud, the Anthropic managed option, and I want to download Message Batch results. Where do my project and workspace go, and what do I use as the credential?**

Both the project and the workspace go in the URL, and the bearer credential is an access token printed by gcloud:

```bash
curl https://claude.googleapis.com/v1/projects/$ANTHROPIC_GOOGLE_CLOUD_PROJECT/locations/global/workspaces/$ANTHROPIC_GOOGLE_CLOUD_WORKSPACE_ID/invoke/v1/messages/batches/$MESSAGE_BATCH_ID/results \
    -H 'anthropic-version: 2026-10-21' \
    -H "Authorization: Bearer $(gcloud auth application-default print-access-token)"
```

The host is `claude.googleapis.com` and the location segment is `locations/global`. After `/invoke` comes the regular endpoint path, `/v1/messages/batches/$MESSAGE_BATCH_ID/results`, where `MESSAGE_BATCH_ID` is the ID of your Message Batch. The shell runs `gcloud auth application-default print-access-token` and inserts its output into the `Authorization` header. Results stream as a `.jsonl` file, one request's result per line.